**Worked example: connecting a clothing store to the reference shopping agent**

Suppose a store that sells shirts in several sizes and colors adopts the shopping agent from anthropics/commerce-agents. Its team implements `StorefrontBackend` from `shopping_agent/backend.py`.

The class requires 11 methods: four for the cart, two each for catalog and orders, and one each for preferences, policies and fulfillment. Three others already have defaults, namely `get_account_context`, `get_disclosure` and `checkout_handoff`.

Each shirt becomes a family record carrying `options`. Every size and color combination becomes a variant record with `option_values` and `variant_of`. When a shopper adds a medium blue shirt, the cart takes that variant's id, as price or restock writes also do, while the gates hold the family's id. The team consults `docs/backends.md` for how common catalog models map onto these records and for what to return if its platform cannot supply a figure.

The store's quantity, inventory, pricing and eligibility rules are enforced in the backend code. The gates check provenance and caps.

If one system is still being connected, its method fails for now and its tool stays registered, so the prompt bytes do not change. (A merchant backend in the same position raises `ChangeNotApplicable` from `merchant_agent/changes.py`.) A single item or seller that the store does not serve, while the system itself is on, is signalled with `NotOffered` instead.

At checkout, nothing in the backend places the order or moves money. `checkout_handoff` names where payment happens, and the host renders it. That place is a hosted checkout URL, or one URL per seller.